**Q: I lead a platform team and want to pilot Agent Skills with Claude Code. What should the first one cover, and who writes it?**

Choose a single piece of knowledge that gets enforced inconsistently today. Typical candidates are a security standard, an API design convention, or a brand rule. If reviewers apply your API conventions on some pull requests and miss them on others, that is a good place to begin. As for authorship, an engineer writes the skill, working from the policy owner's written source of truth and using Claude to help. The result is a folder with a SKILL.md file whose frontmatter says when the skill triggers and whose body says what to do.